# Troubleshooting: "Incompatible auth server: does not support dynamic client registration"

**Symptom.** Signing in to a remote Model Context Protocol (MCP) server from Claude Code fails with an error like "Incompatible auth server: does not support dynamic client registration."

**Cause.** Dynamic Client Registration is the automatic OAuth setup in which Claude Code registers itself as a client. This server doesn't support it and requires pre-configured credentials. Servers that use a Client ID Metadata Document (CIMD) in place of Dynamic Client Registration are also supported, and Claude Code discovers them automatically, so manual registration is the step to take when automatic discovery fails.

**Fix.**

1. Create an OAuth app in the server's developer portal and note its client ID and client secret. If the form asks for a redirect URI, choose any available port and enter `http://localhost:PORT/callback` with that port.
2. If the server is already in your configuration, run `claude mcp remove <name>`.
3. Add the server with the credentials. `--client-id` carries the app's client ID, and `--client-secret` opens a prompt with masked input for the secret. If you registered a redirect URI, `--callback-port` has to match its port, which is 8080 here:

```bash
claude mcp add --transport http \
  --client-id your-client-id --client-secret --callback-port 8080 \
  my-server https://mcp.example.com/mcp
```

4. Run `/mcp` in Claude Code and complete the login in your browser.

**Check.** Running `claude mcp get my-server` verifies that OAuth credentials are configured for the server.

**Limit.** These OAuth flags apply only to the HTTP and SSE transports.